**I'm building a long-running agent on Claude Fable 5.1. It sometimes edits its history and hands off to another model. What should I learn first?**

Two topics match your design. The first is the model-specific prompting guidance for Claude Fable 5.1, which Anthropic wrote for long-horizon and agentic work like yours.

The second is preserved thinking. That is the name for the rules on when Claude Fable 5.1's thinking blocks stay usable, and it covers both things your agent does: switching models and changing the conversation. Adaptive thinking is always on for Claude Fable 5.1, so check those rules before assuming that earlier thinking blocks remain usable after a handoff or an edit.